Swap the `system` prompt, change `tools`, or rewrite an older message, then return a thinking block that came after it, and Claude Opus 5.6 refuses the Messages API request by default. The content ahead of that block no longer passes the API's prefix check, and the response is the 400 error described as "bound to a different conversation". The same edit inside a Message Batches item raises no error by default. There, the API can remove the thinking blocks that failed instead.